A logistics company runs two Claude products: a dispatch chat built on the Messages API with hand-written refusal retries, and a background worker on Managed Agents. Finance asks whether both can avoid paying to cache a conversation again when a refused turn moves to another model.

Fallback credit applies to the dispatch chat. It is in beta on select models through the Messages API and isn't available in Managed Agents. You need it only when you write the retry yourself. Send the `fallback-credit-2026-07-01` beta on both requests, and put the refusal's token on the retry. In Python, with `response` as the refusal and `messages` unchanged:

```python
token = response.stop_details.fallback_credit_token
retry = client.beta.messages.create(
    model="claude-opus-4-8",
    max_tokens=1024,
    cache_control={"type": "ephemeral"},
    messages=messages,
    fallback_credit_token=token or anthropic.omit,
    betas=["fallback-credit-2026-07-01"],
)
```

Some refusals carry no token, which is why the code can omit it.